When a user asks to check which timer is running in Toggl Track, to start or stop one, to log time or to look at time reports, the request falls within the cases named in the description of a single skill shipped with a Claude marketplace plugin. That plugin is Toggl Time Tracker, and the skill it includes is called "toggl".